`auto` should not be set on a Claude Managed Agents custom tool until the SDK serving that tool has been upgraded, and the same condition holds for `always_ask`. In a self-hosted environment, custom tools are served by your SDK worker, which passes them to the lower-level `tool_runner()`. That worker's SDK is the one to upgrade first. The change to the custom tool's setting follows afterward.